An engineering director's teams use Claude Tag in Slack. She wants to learn what kinds of work people bring to it, and she asks a developer whether the conversations can be fetched through an API instead of hunted down channel by channel.

The Claude Code 2.1.323 changelog announced a way. Claude Tag sessions started in Slack were added to the Compliance API. The addition supports two operations: listing the sessions and reading their transcripts. The developer can get the list of sessions and read the transcripts the director is interested in.

There are conditions to check first. The addition is for Enterprise plans, so the company's plan matters. It was announced in beta. It also covers Claude Tag sessions that were started in Slack.